**The `queues` and `users` sub-paths of a Zoom Contact Center inbox**

`/contact_center/inboxes/{inboxId}/queues` and `/contact_center/inboxes/{inboxId}/users` control access to an inbox in the Zoom Contact Center API. The first deals with queues and the second with users. On both, GET retrieves the list, POST assigns access and DELETE removes it. The operation IDs in the Zoom plugin's endpoint inventory are:

```
GET    /contact_center/inboxes/{inboxId}/queues   listInboxQueues
POST   /contact_center/inboxes/{inboxId}/queues   assignInboxQueues
DELETE /contact_center/inboxes/{inboxId}/queues   unassignInboxQueues
GET    /contact_center/inboxes/{inboxId}/users    listInboxUsers
POST   /contact_center/inboxes/{inboxId}/users    assignInboxUsers
DELETE /contact_center/inboxes/{inboxId}/users    unassignInboxUsers
```